**An empty log doesn't prove a quiet page**

No entry for a failed request may simply mean that nothing recorded it. Either the request happened before your browser automation attached to the tab, or the automation can't capture that kind of event. Console messages go missing for the same two reasons. Those are the bounds on what Claude receives from `read_network` and `read_console`, two member tools of the browser use tool, `browser_toolset_20260801`.